**Q: Sandbox is done. Two things left on my mind for the Claude bash tool: which commands get through, and how much of the machine they can use. Recommendations?**

For the first, validate each command before running it, and use an allowlist (commands you permit) rather than a blocklist (commands you forbid). A blocklist misses anything it didn't anticipate. A Python starting point:

```python
ALLOWED_COMMANDS = {"ls", "cat", "echo", "pwd", "grep", "find", "wc", "head", "tail"}
```

A simple check built on a set like this catches obvious mistakes and isn't an enforcement boundary.

For the second, set resource limits on the shell process covering CPU, memory and disk, for example with `ulimit`. Both controls live in your application, since the Claude API bash tool is client-side, and both add to isolation without replacing it.